**Q: If I name a Zoom product in my request, say the Video SDK, does the Zoom plugin's `start` skill just take that name and load the matching docs?**

It is told not to work that way. In the partner-built Zoom plugin for Claude (anthropics/knowledge-work-plugins), the `start` skill instructs Claude to classify a request "by job-to-be-done, not by product name alone." What you are trying to accomplish matters, and a product name by itself does not settle the classification. Claude then routes the request into the right implementation skill, such as the one for bots or the one for meeting flows. Product-specific Zoom references come last: the skill has Claude pull them in only after the route is clear.